**One of our customers dropped off Anthropic's eligibility list. Did they just lose ZDR?**

*We've been serving them with zero data retention for months, and they aren't in the latest file. Slightly panicking here.*

In general they keep their eligibility. On Claude Platform, what counts is whether the end customer (your customer) was eligible at the time you first served them with zero data retention (ZDR). If so, they remain eligible after coming off the list, unless Anthropic tells you otherwise. The mark on their user profile also stays as it is. Claude Opus 5.6 has its own timing rule: for that model, the customer must be eligible when you first serve them with ZDR on or after February 1, 2027.